**Q: Claude sometimes starts a long `nohup` job on our self-hosted runner host and ends its turn. Can I stop the runner from releasing that idle session until the job is done?**

Yes, with `--hold-idle-file`, which requires Claude Code v2.1.311 or later. Start the runner with that flag pointing at a file, and keep touching the file from the host while the leftover processes run. The runner holds the idle session while the touches continue, up to the `--max-hold-min` cap.

The runner must run as a dedicated non-root user. If it runs as `root`, its sessions can touch the file themselves, so switch users first. Claude Code self-hosted environments are in public beta on Team and Enterprise plans.